A value such as `claude_artifact_version_abc123` is a tagged ID that identifies an artifact version in the Claude API's Compliance API. To download the full text of that version, a caller writes the tagged ID into the URL, directly after `/v1/compliance/apps/artifacts/` and before `/content`. The slot it occupies is the string path parameter `artifact_version_id` of the Download artifact content endpoint, which is called with GET.